**Q: Should the reply to `wait` summarize the job's output, or say whether the job is done? I have a late result going out with it.**

**A:** It needs neither. On the Claude Messages API, a late result is a later `tool_result` block for an async call, and it carries its own output and state. When the message that answers `wait` includes one, Anthropic recommends this `content` for the answer:

```text
A result arrived.
```

The wording is identical whether the late result is final or is itself `status: "running"`, so you don't need a separate phrase for partial progress. The API doesn't check the text. Its purpose is to tell Claude how the wait ended. Send it as an ordinary `tool_result` block, because the answer to `wait` can't be a running result.